**Ten seconds between telemetry tests**

Ten seconds is the wait that the beta Claude API asks for between tests of the same telemetry destination; an earlier request may get status 429. Each test delivers a single span called `anthropic.test`, carrying the headers registered for the destination, in one attempt that is not retried, and then reports how the destination answered. The endpoint behind this is Test a Telemetry Destination:

```
POST /v1/organizations/telemetry_destinations/{destination_id}/test
```